**How to audit dashboards and alerts against the metrics-review skill**

The metrics-review skill in Anthropic's product-management plugin (repository anthropics/knowledge-work-plugins) names six dashboard anti-patterns and four rules of alert hygiene. Together they can serve as an audit.

*Check the dashboard for each anti-pattern.*

1. Look for vanity metrics, which always go up but do not indicate health. Total signups ever and total page views are the skill's examples.
2. Check whether you have to scroll. If the dashboard does not fit on one screen, it has too many metrics and some should be cut.
3. Find numbers with no comparison, such as a current value that has neither a previous period nor a target beside it.
4. Check for staleness, meaning metrics that have gone months without being updated or reviewed.
5. Ask whether it is an output dashboard. Counting tickets closed or PRs merged measures team activity rather than user and business outcomes.
6. Ask who reads it. One dashboard for all audiences is an anti-pattern, since executives, PMs and engineers need different views.

*Then check the alerts.*

7. Confirm that each alert is actionable. The skill's rule is, "If you cannot do anything about it, do not alert on it."
8. Review and tune alerts on a regular basis, because people who see too many false positives start ignoring every alert.
9. Name an owner for each alert, the person who responds when it fires.
10. Give each alert an appropriate severity level, since not everything is P0.